A developer built an MCP server that lets Claude look up library books. The server records its own traces, but they float apart from the Claude API's traces, and she has been matching them by timestamp.

The Claude API supplies a proper link. It sends a W3C `traceparent`, the standard trace context value, in `params._meta` of MCP requests such as `tools/call`. In a `tools/call` request, the value references the MCP client span in the API's trace.

Her server reads `traceparent` from `params._meta` and uses it as the parent context for the OpenTelemetry spans it creates, which places those spans under the API's spans. This works for servers connected with the Messages API's MCP connector or the Managed Agents MCP connector. The value is sent when the request to the Claude API has a `traceparent` header or a destination (a configured OTLP endpoint) receives its spans.